**Main topics in "AI Capabilities and Limitations"**

*What are the big themes in the Claude Academy course "AI Capabilities and Limitations"? Just the outline, please.*

The course is built around four core topic sections, in this order:

1. Next Token Prediction
2. Knowledge
3. Working Memory
4. Steerability

Two further sections frame them. "Getting started" comes before the four topics and opens the course, while "Putting it all together and next steps" comes after them and closes it. Counting all of these, a learner on Claude Academy (academy.claude.com) moves through six sections, beginning with "Getting started", continuing from Next Token Prediction through Steerability, and finishing with the wrap-up section.